**Q: Okay, I've got the `mcp-server-dev` plugin. How do I actually kick it off? Is there a special command I have to memorize?**

There is a command, but you can skip it. Anthropic's `mcp-server-dev` plugin can be started in two ways. The first is plain language: ask Claude to "help me build an MCP server", and the plugin's entry skill, `build-mcp-server`, will trigger. The second is to invoke that skill directly:

```
/mcp-server-dev:build-mcp-server
```

The command joins the plugin name and the skill name with a colon. Either route brings you to the same place, the `build-mcp-server` skill, which then asks about your use case and recommends a path for building the server.